To make clear what intellectual property license comes with a Contribution, whether it arrives from a person or from an entity, Anthropic, PBC needs every Contributor's signed Contributor License Agreement (CLA) on file. The document describes itself as protecting three parties: the Contributor, Anthropic, and Anthropic's users. This requirement and this description appear at the opening of the Individual Contributor License Agreement v2.2 for the Claude for Legal project.